Everlaw appears in the Claude marketplace on claude.com as an integration for use with Claude. Its listing sums up the purpose in one line: "Search and explore your Everlaw database in Claude." A user who connects it can therefore work with the contents of their Everlaw database from inside Claude. The entry sits at https://claude.com/marketplace/plugins/everlaw and carries an "Add to Claude" link.